**How to move from a quick lookup to Research in the Claude app**

Career planning with Claude often starts with small questions and grows into a bigger one. These steps cover the point at which you switch features.

1. **Begin with Web Search for small questions.** Web Search is Claude's ability to find current information online, and it is the right feature while you want fast, specific answers to anchor your plan. Check that it is enabled. In the new Claude experience there is no toggle to check, because Claude searches the web when it helps.

2. **Notice when the question needs depth.** Asking for a single detail about an employer is a lookup. Asking how product management, product design and UX research roles compare as paths for you is an in-depth analysis, which is what the Research feature is meant for.

3. **Turn Research on.** Open the (+) menu in the chat bar and enable Research there.

4. **Write the request.** State the roles and companies you care about and what you want to learn. For example: "Analyze Product Designer roles at design collaboration platforms and UX Researcher roles at travel platforms, and explain how they differ."

5. **Expect a wider search.** Research looks across your tools as well as the web, so its reach includes more than public pages.

6. **Return to Web Search for follow-up details.** When the next question is brief and specific again, a quick lookup is enough.